**Field Notes: Claude and Office Documents in Legal Work**

Several features in Anthropic's guide to Claude for the legal industry involve Word, Excel, PowerPoint and related tools, and each does a distinct job.

**Add-ins work inside the app.** Available from the Microsoft Marketplace, they put Claude in Word, Outlook, Excel and PowerPoint. A lawyer can redline a contract with tracked changes and turn the analysis into a memo without leaving the app.

**The Microsoft 365 connector reaches content.** Through it, Claude can search and analyze material in Outlook, Teams, SharePoint and OneDrive. Add-ins and the connector are the two ways legal teams use Claude for Microsoft 365, and Outlook is covered by both.

**Context moves across the suite.** A redline drafted in Word can be turned into a client update without rebuilding anything. Anthropic positions Claude for Microsoft 365 as best for in-place drafting, redlining and comparison.

**Skills create files.** Skills are reusable workflows that teach Claude a task. Anthropic offers pre-built ones for PDF, Word, Excel and PowerPoint creation, and firms may write their own, either in Markdown with no code or, for advanced cases, with executable scripts. Both kinds are uploaded in Claude.ai settings, Claude Code or the API.

**Other connectors sit beside Microsoft's.** Connectors give Claude access to a specific data source. Among those the guide lists as most relevant to legal organizations, Microsoft 365 and SharePoint appear under productivity and collaboration together with Asana, Google Workspace and Slack. The same list places Harvey, Legora, LawVu and SolveAI under legal AI assistants, skills and expert network, and it groups Free Law Project, Courtroom5, Descrybe and Boardwise under public service.